**`--full` and `--redo <section>` in the corporate-legal plugin**

`--full` and `--redo <section>` are two options of the cold-start-interview skill, the setup interview of Anthropic's corporate-legal plugin (anthropics/claude-for-legal). Claude mentions both when closing a quick setup. The first runs the whole interview and is available at any time. The second repeats a single part of the interview, named in place of `<section>`.

```
/corporate-legal:cold-start-interview --full
/corporate-legal:cold-start-interview --redo <section>
```